Lucia is building an export of a travel agent's saved notes. Fetching one note returns its text, yet listing all of them returns entries with no text, and she wonders why the two calls differ.

The difference comes from `BetaManagedAgentsMemoryView` in the beta Memories API for Claude Managed Agents. It takes `"basic"` or `"full"` and sets whether a `memory` or `memory_version` in the response includes its `content`. The default depends on the operation: `full` on retrieve operations, and `basic` on list, create and update operations. Her retrieve call used `full`, and her list call used `basic`.

For the export, Lucia can choose `full` when listing. That choice has a limit: with `full`, list operations return at most 20 items per page, so an export of more than 20 notes has to read several pages.